The rework is finished, and a quality lead wants the case off her site's open list. With the `ncr-writeup` skill in Claude for Manufacturing she has to say so, because closing a nonconformance report (NCR) is the user's decision and never the skill's.

She types "close NCR-2026-0141." The skill tells Claude to read that NCR's row in the site's Quality Register, set `status: closed` with `closed_at` and `closed_by` as she gave them, and republish the register. The NCR then leaves every open count and moves to the closed section.

Claude is also told to say that this closes the NCR in the register only. The NCR in the plant's quality system is a separate matter, and it is closed by whoever owns it there.